# How to get local recording permission with the Zoom Meeting SDK on Windows

These steps follow the Windows local-recording guide in the partner-built Zoom plugin, published in Anthropic's knowledge-work-plugins repository. In the code, `g_recordController` is the `IMeetingRecordingController` obtained from the meeting service.

1. **Wait until you are in the meeting.** Permission must not be checked until the meeting status is `MEETING_STATUS_INMEETING`.

2. **Request permission if you are not the host.** Non-host participants need to ask first, through `RequestLocalRecordingPrivilege()` on the recording controller.

3. **Switch on the result of the start call.** `StartRecording(startTime)` returns an `SDKError`. The guide's example treats a missing permission as the cue to send the request. This excerpt shows its first three cases:

```cpp
SDKError err = g_recordController->StartRecording(startTime);
switch (err) {
    case SDKERR_SUCCESS:
        std::cout << "Recording started" << std::endl;
        break;
    case SDKERR_NO_PERMISSION:
        std::cerr << "No permission to record" << std::endl;
        g_recordController->RequestLocalRecordingPrivilege();
        break;
    case SDKERR_WRONG_USAGE:
        std::cerr << "Cannot record now (meeting not started?)" << std::endl;
        break;
}
```

The full example also handles `SDKERR_SERVICE_FAILED`, printing "Recording service failed", and `SDKERR_NO_RECORDING_IN_PROGRESS`, printing "No recording in progress".

4. **Read the outcome of the request.** The result arrives in the `onLocalRecordingPrivilegeRequestStatus` callback as a `RequestLocalRecordingStatus`, an enum with four values. `LocalRecordingRequestStatus_Granted` means the request was approved, `LocalRecordingRequestStatus_Denied` that it was denied, and `LocalRecordingRequestStatus_Timeout` that it timed out. `LocalRecordingRequestStatus_None` carries no status.